A greenhouse-automation company removed a `bin/` folder from one plugin, reran its Claude Enterprise dry run, and got a pass, although a complaint about another plugin's `owners` key was still listed. The developer suspects a bug.

The result is correct. In the Plugins API's `plugin_marketplace_validation_report`, `valid` is `true` when `marketplace.json` is well-formed and `plugin_errors` is empty; warnings never turn it `false`. The earlier report contained:

```json
{
  "valid": false,
  "plugin_errors": [
    {
      "name": "deploy-helper",
      "error": "The plugin has a top-level bin/ directory.",
      "error_code": "marketplace_sync_bin_directory_not_allowed"
    }
  ],
  "plugin_warnings": [
    {
      "name": "release-notes",
      "warnings": [
        {
          "message": "plugin.json has unrecognized top-level keys: owners",
          "error_code": "marketplace_sync_plugin_unrecognized_keys"
        }
      ]
    }
  ]
}
```

`plugin_errors` names the plugins that a synchronization would skip, each as `{name, error, error_code}`. `plugin_warnings` holds `{name, warnings: [{message, error_code}]}` entries. Fixing the only error was enough to flip `valid`.